Cross-app mode in Claude for Microsoft 365 carries relevant context from one app to the next automatically, so nothing has to be copied and pasted by hand between Excel, PowerPoint, Word, and Outlook. Suppose a user has been building a financial model in Excel and then asks for a summary deck or an investment memo. Claude already understands the model's structure and key outputs, and the user does not need to explain them again.